When a co-browsing session built on the Zoom Cobrowse SDK reports 1001, the matching name is SESSION_START_FAILED. A report of 1011 corresponds to SESSION_JOIN_FAILED, and 1016 corresponds to NETWORK_ERROR. These pairings are the ones given by the zoom-cobrowse-sdk skill in the Zoom plugin for Claude, which files each of the three codes under session errors and not under its PIN, auth or service categories.